Priya, a developer at a small agency, starts a Gmail labeling script and finds that it never finishes, so she stops it by hand after each pass. She would like it to do one sweep and quit.

The Accounting Email Listener, a Python script in the email-agent demo of anthropics/claude-agent-sdk-demos, has two modes. Continuous mode is the default: it keeps running and checks every 5 minutes. Single run mode runs once and exits, which is useful for cron jobs. The mode is switched by editing the `main()` function in `accounting_email_listener.py`, which looks like this:

```python
# For continuous monitoring (default):
listener.run_continuous(check_interval_minutes=5)

# For single run:
# listener.run_once()
```

For a single sweep, Priya comments out the `run_continuous` line and uncomments `listener.run_once()`.